`agent.thread_message_sent` means outgoing and `agent.thread_message_received` means incoming, always relative to the thread whose stream carries the event. Both occur in multiagent sessions of Claude Managed Agents (beta). On the primary thread, a sent event shows the agent that the session runs giving another agent a task or a follow-up message. A received event there shows another agent passing back a report or a question.